**Plugins > Skills** is the page in Claude Desktop for Claude for Government where a user sees their skills, the instruction sets that Claude loads for matching tasks. On earlier versions of the app the same page is **Customize > Skills**. From this page the user can turn on or off the skills they created or uploaded. Opening one of those self-created or uploaded skills also lets the user delete it.